**Four misconceptions about dropped thinking on the Claude API**

With the beta header `thinking-binding-controls-2026-08-01`, a response from a model that supports thinking, such as `claude-opus-5-6`, carries an `input_transformations` array beside `usage`. It reports on preserved thinking, including the prefix check, which a thinking block fails when content before it has changed. These four beliefs lead to wrong conclusions.

**"The array only lists dropped blocks."** It also lists invalid blocks that were let through. An empty array therefore says two things: nothing was dropped, and nothing invalid passed.

**"If Claude read the block, nothing is wrong."** An entry of type `thinking_mismatch_allowed`, with reason `prefix_binding_mismatch`, marks a block that failed the prefix check and was read unchanged anyway. The block is billed, and the cause is still yours to fix. This entry shows up only on some models, and only on requests that leave `thinking.block_binding.prefix_mismatch_behavior` unset.

**"Every `thinking_dropped` entry is a bug in my code."** The reason decides that. With `model_binding_mismatch`, the model serving this request can't read blocks from the model that produced them, and the right response is to keep sending the whole conversation. With `organization_binding_mismatch`, another account produced the block, so the API dropped it. Neither is yours to fix.

**"A good test asserts that the array is empty."** That assertion also fails after a model switch, because entries with `model_binding_mismatch` or `organization_binding_mismatch` are expected then. The build goes red although your code changed nothing before the block. A prefix check test should fail on one condition only: an entry whose reason is `prefix_binding_mismatch`.